# Diagnosis codes and procedure codes: two validation paths compared

A prior authorization request carries ICD-10 diagnosis codes and CPT/HCPCS procedure codes. The Intake & Assessment subskill (Subskill 1) of the Prior Authorization Review skill, published in Anthropic's anthropics/healthcare GitHub repository, tells Claude to validate both kinds, but by different routes.

| | ICD-10 diagnosis codes | CPT/HCPCS procedure codes |
|---|---|---|
| Route | ICD-10 MCP connector | WebFetch to the CMS Fee Schedule |
| Where | Step 2 | Step 2b |
| Pattern | One batch validation, then a detail lookup per code | Sequential, each code fetched in turn |
| Mistake to avoid | Repeating the validation call, or passing an array to the details tool | Skipping the check because no MCP connector exists |

On the diagnosis side, all codes go into one call, and each code then gets its own lookup, since `icd10_get_details` takes a single code only:

```python
icd10_validate(codes=[...])
icd10_get_details(code="...")
```

No MCP connector is available on the procedure side, yet validation there is still required. The subskill leaves room for a custom CPT/HCPCS connector if one is available. Otherwise Claude is to use WebFetch, with the Physician Fee Schedule search at https://www.cms.gov/medicare/physician-fee-schedule/search as the primary resource.

What the two routes share is visibility. The subskill wants notifications displayed around MCP calls and WebFetch calls alike, and it offers four reasons: they build an audit trail of all data sources, they demonstrate how thorough the review is, they keep decision-making transparent, and they highlight MCP capabilities to the user. Each route has its own success message: `✅🔢 ICD-10 MCP Connector invoked successfully` for diagnosis codes and `✅💳 CPT/HCPCS codes validated via CMS Fee Schedule` for procedure codes.